To study prompt caching and the rules that govern it within Claude Academy's "Claude with Google Cloud's Vertex AI" course, look between the modules on Retrieval Augmented Generation and the Model Context Protocol. The lessons there also take in extended thinking, support for images and citations. This part of the course is named "Features of Claude".